**Q: I've put real effort into learning to work well with AI tools like Claude. Should I keep that quiet when I'm job hunting, or does it count for something?**

It counts. Claude Academy's AI Fluency for Students course, in its lesson "AI in career planning," says that AI Fluency is itself becoming a valuable career skill, one worth developing and worth highlighting. So you can showcase it instead of hiding it. Keep one distinction in mind from the same lesson: showing that you're fluent with AI is different from submitting generic AI-generated resumes and cover letters, which employers spot easily. Present the skill in materials that are authentic and written in your own voice.